Print on demand businesses, digital product sellers, online boutiques, dropshippers and sellers serving wholesale buyers are all named as a fit for Shopify, which is said to give them "the foundation to build, sell, and grow." Selling online, in person, B2B, on marketplaces and internationally is also described as supported. Both statements come from the Claude marketplace listing for the Shopify plugin.